**Q: I set up a Zoom webhook and nothing ever reaches my server. I assumed that once the URL is registered, events just start flowing. Am I missing a step?**

Probably, yes. For the symptom "Webhooks not arriving", the `build-zoom-rest-api-app` skill in the partner-built Zoom plugin for Claude (anthropics/knowledge-work-plugins) notes that CRC validation is required. Check first whether your server handles that validation. The skill sends you to its Webhook Server example, `examples/webhook-server.md`, which covers CRC validation and the signature check. For more depth on webhooks, including the event catalog, the skill cross-references the related `zoom-webhooks` skill.